**IP allowlist, tenant restrictions, and Claude Tag**

The IP allowlist and tenant restrictions of a Claude organization, available on the Enterprise plan, don't cover the messages people send Claude in Slack through Claude Tag. Those messages reach Anthropic from Slack's servers rather than from the sender's network. Both controls still apply to the organization on claude.ai, for example when an Owner changes Claude Tag settings. To limit who can message Claude in Slack, use the restriction toggle for who can use Claude.